A market-research firm summarizes survey answers with Claude in bulk jobs. An analyst needs to download the finished summaries, and the developer is hunting for a dedicated "download results" permission to add to the analyst's AWS role, which already carries `AnthropicReadOnlyAccess`.

Nothing needs adding. On Claude Platform on AWS, the single IAM action `GetBatchInference` authorizes reading a batch's metadata (`GET /v1/messages/batches/{id}`) as well as downloading its results (`GET /v1/messages/batches/{id}/results`). Because the name begins with `Get`, it falls within the `Get*` wildcard of three managed policies, the policies provided for common access patterns: `AnthropicReadOnlyAccess`, `AnthropicInferenceAccess` and `AnthropicLimitedAccess`.

The analyst's existing policy thus already covers the download. The same holds in the other direction: giving someone one of these three policies so that they can inspect batches also grants them the batch output.